**Will our developers lose cloud sessions now that it's a separate toggle?**

*We're on Claude Enterprise, and our "Developer" custom role has included Claude Code for a long time. I now see separate switches for cloud sessions and remote control. Do I have to turn those on before people get locked out?*

No action is needed to keep access. In an Enterprise organization, a custom role (a named set of feature permissions assigned to groups) that already granted Claude Code has both Claude Code cloud sessions and Claude Code remote control turned on, so your users' access doesn't change.

You only need to step in to restrict one of them. Open the role in Organization settings > Roles, go to its Capabilities tab, and turn off cloud sessions or remote control under Claude Code.